Anthropic was described by GitLab's Taylor McCaslin as a partner with shared values. McCaslin, Group Manager of Product, Data Science AI/ML at the DevSecOps company, said in Anthropic's customer story on GitLab: "Anthropic shares our values of privacy and transparency and are straightforward to work with. That's especially important for us as an enterprise organization that builds reliable software."